**`sharepoint_find_site` and other Microsoft 365 connector additions**

`sharepoint_find_site` is the tool for finding SharePoint sites that Claude Desktop v19.39161.1 (2026-12-17) added to its built-in Microsoft 365 connector on third-party (3P) deployments. The same release gave the connector a search for flagged email and the ability to mark email read or unread, the latter where the connector's `scope` includes `Mail.ReadWrite`. It also came with a side effect: nine of the connector's tools asked for permission again even after an earlier "Always allow", and this applied in scheduled tasks too.